A visible placeholder on a slide, along with a note about it in Claude's reply, means a number or fact wasn't in the material you provided. Claude may instead ask you directly for the missing item; it's designed to do one or the other when building decks with Claude Slides. This doesn't replace your own review. Before presenting, always go through the details, examine any assumptions Claude made, and compare the figures with the material they came from.